**Q: Which skills in the Zoom plugin do I need for an app that meeting participants use together? I assume OAuth is the main one.**

OAuth is needed, but it is the supporting skill. The Collaborative Apps guide in the Zoom plugin (partner-built, in Anthropic's knowledge-work-plugins repository) names two skills. The primary one is zoom-apps-sdk, specifically its Collaborate Mode and App Communication parts. The second is oauth, which covers authentication. The guide's skill chain puts them in this order:

```
zoom-apps-sdk (Collaborate + Communication)  -->  oauth (authorization)
```

So the work starts from zoom-apps-sdk for the shared experience and messaging, then moves to oauth for authorization.